A hackathon team has four hours to demo a trivia host for pub quizzes and wants to know the least they must fill in to get going on Claude Managed Agents. Before any session can start, they need an agent object, the stored configuration that sessions refer to by ID. Only two of its fields are required: `name`, a human-readable string, and `model`, the Claude model ID. The smallest body for `POST /v1/agents` is therefore:

```json
{
  "name": "Trivia host",
  "model": "claude-opus-5-6"
}
```

The other seven fields are optional: `system`, `tools`, `mcp_servers`, `skills`, `description`, `multiagent` and `metadata`. Since agents are versioned and updated in place, the team can begin with the two required fields and add a `system` prompt giving the host its personality once the demo works.